**Claude Tag's triage workflow**

Claude Tag triages a CI incident at Anthropic by kicking off a dynamic workflow. An orchestration agent spins up executor subagents to investigate each dependency and source of truth: Grafana, the log store, PagerDuty, GitHub, Kubernetes and Slack incident channels, all wired up via MCP Connectors. Chasing multiple leads in parallel helps reduce MTTR (mean time to resolution). Executors report back, and the orchestrator synthesizes their findings into a SITREP, or situation report. Sachin Malhotra described the design on August 18, 2026.